**One shared request builder serves our Claude Opus 4.6, 4.5 and 4.1 jobs. Which options can't it emit for Claude Opus 5.6?**

For jobs from all three models, strip out thinking budgets and the sampling parameters (`temperature`, `top_p` and `top_k`). Claude Opus 5.6 rejects both, and its thinking is always on: omit `thinking` or set its type to `"adaptive"`.

Jobs from Claude Opus 4.5 and Claude Opus 4.1 have one more removal, which is prefill. Prefill means ending `messages` with an assistant turn that you have already started writing, and Claude Opus 5.6 rejects it. A Messages API request that keeps any of these options can come back with a 400 error.